`anthropic` 1.1.0 and `pause_turn`

Version 1.1.0 of the `anthropic` Python package is the release from which the beta tool runner, `client.beta.messages.tool_runner(...)`, resumes `pause_turn` by itself. That value is the Claude API `stop_reason` for a turn paused because a server-side tool hit its iteration limit. On 1.1.0 and later the runner carries the paused turn forward, while earlier releases of the package do not perform the resume.